An infrastructure team runs a database migration agent on its own machines. As an emergency brake, an engineer interrupts the agent, waits for the pending call to show an error result, and considers the migration step cancelled.

That brake is unreliable. In Claude Managed Agents (beta) with async tools, the agent makes tool calls from scripts, and the server closes a call by writing a result with `is_error` set to `true`. An interrupt ends the script, and its open calls are closed that way.

In a self-hosted sandbox, however, a worker can still run a call that the server has closed, for example when the worker next claims the session. The error result doesn't guarantee that the migration step will never execute. The team shouldn't rely on a closed call to prevent an action in its self-hosted sandbox.